The idle policy of the claude-quickstarts Cloudflare Worker self-hosted sandbox demo is the SDK default. It decides when the per-session runner shuts down. The runner exits 60 seconds after a `session.status_idle` event that carries `stop_reason: end_turn`. If any other event arrives, the clock is reset.